The Concentriq LS plugin for Claude includes four annotation tools, as shown in its Claude marketplace listing. The plugin connects Claude to Concentriq LS for work on pathology images, and creating annotations is one of the abilities the listing describes. The annotation tools are:

```
create_annotations
delete_annotations
get_annotation
list_annotations
```

Three of these names use the plural form, while `get_annotation` is singular.